Claude does not have to reach an auth server's `/authorize` URL itself. It takes the `authorization_endpoint` value from the OAuth discovery metadata and sends the user's browser there. An organization whose auth server sits behind a source IP allowlist can therefore leave `/authorize` on its current allowlisted host without adding Anthropic's egress IP ranges. Discovery, client registration and token exchange do need a path from Claude's backend, and the tunnel provides it. In MCP Tunnels, a private-beta feature, this arrangement is called a split-endpoint configuration.